Which workspaces exist, how heavily Claude has been used, and what that usage cost are questions with a single place to look for anyone running Claude Platform on AWS, the Anthropic-operated Claude service reached through an AWS account. The path begins on the AWS side: the user signs in through the AWS Console and arrives at the Claude Console, which displays all three kinds of information.